Okta is an example of an identity provider that demands an exact port match on the sign-in redirect, whereas Entra ID accepts any loopback port. For the bootstrap sign-in in Claude Desktop on 3P, Entra ID therefore works with a fresh free port each time, and a strict provider needs a fixed one. At the strict provider, the URI to register is `http://127.0.0.1:<port>/callback`. It becomes `http://localhost:<port>/callback` when `redirectHost` is `localhost` rather than `127.0.0.1`, a choice meant only for a registered redirect URI that specifies it. The fixed port is the `redirectPort` attribute of `bootstrapOidc`.